**Someone told me the Java and Rust clients share the same WIF accessors, so I can paste between them. True?**

For two of the three. In the Anthropic Java and Rust SDKs, Workload Identity Federation (WIF) resources are reached through method chains, with parentheses on every segment. Federation issuers (registered OIDC providers) are `client.organization().federation().issuers()` in both languages, and federation rules (bindings from an issuer to a service account) are `client.organization().federation().rules()` in both.

Service accounts are the exception:

- Java: `client.organization().serviceAccounts()`
- Rust: `client.organization().service_accounts()`

Either SDK sends the `org:admin` access token from `ANTHROPIC_AUTH_TOKEN` to these Claude Admin API endpoints, or performs the federation exchange itself when it runs in an automated workload.